**Comparison: on-call, performance and compliance agents in Anthropic's agentic coding guide**

Anthropic's guide "Scaling agentic coding across your organization" reported that, as of August 2025, teams were creating domain-specific AI assistants by building specialized agents on agentic coding platforms like the Claude Code SDK. Such assistants understand the technical challenges and business requirements of the team that builds them. Three of the guide's example agents differ in what they examine and what they change.

| | Intelligent on-call automation | Performance optimization agents | Regulatory compliance agents |
|---|---|---|---|
| What they examine | System health, complex log files, and errors across microservices | Application performance, including database query performance | Codebases, which they audit continuously |
| What they work out | How errors correlate across services | Where the bottlenecks are | Whether there are compliance issues under requirements they understand, such as GDPR, SOX and HIPAA |
| What they do | Implement targeted fixes | Implement optimizations | Automatically implement required controls and documentation |

The guide adds detail for the first two types. On-call agents can take on routine incidents such as memory leaks, database connection issues or service scaling, and they escalate only when human judgment is required. Performance agents can suggest indexing strategies or optimize algorithm implementations based on production metrics.

Databases appear in both of those descriptions in different roles. A connection issue is a routine incident for the on-call agent, while query performance is something the performance agent can monitor.